A startup selling a recipe-planning app calls Claude through a standalone Claude Console organization on the Claude API. Its backend developer wants a nightly job that copies organization events into the team's log store, but has no claude.ai enterprise account to get a credential from.

A Console Admin API key fits. It starts with `sk-ant-admin01-...`, and an organization admin creates it on the Admin keys page at `platform.claude.com/keys/admin-keys`, after enabling the Compliance API. The key serves the Admin API, and within the Compliance API it reaches two areas: the Activity Feed and Safety Cases.

The nightly job needs only the Activity Feed. If the team later wants Safety Cases, timing matters: the key must be created while the Safety Cases API is available. Chats, files and projects belong to the other key type, the Compliance Access Key of Claude Enterprise.